**Q: Am I right that Claude won't close stale incidents by itself when it writes the On-Call Kit handoff?**

You are. The Drift check in the `handoff` skill of Anthropic's On-Call Kit includes a "zombie list": open incidents with no update for longer than a templated threshold, which the skill writes as `{{72h}}`. Each entry comes with its three-leg staleness evidence, following the lifecycle section of the kit's `ONCALL.md` file.

The skill frames every entry as "close it or update it" and says these incidents are never closed by Claude, citing rule 2 of the kit's standing rules.